# The interaction span in Claude Code tracing

Claude Code's OpenTelemetry tracing, a beta feature, represents a turn as a tree of spans. A user prompt that starts a turn opens the root, named `claude_code.interaction`, and API calls, tool calls, and hook executions become its children. Like all Claude Code spans, the root carries the standard telemetry attributes along with `span.type`, whose value matches the span's name.

Three attributes describe the prompt and the turn. `user_prompt` is meant for the prompt text, but its value is the placeholder `<REDACTED>` until the gate variable is set:

```bash
export OTEL_LOG_USER_PROMPTS=1
```

No gate applies to `user_prompt_length`, the number of characters in the prompt, or to `interaction.duration_ms`, the wall-clock duration of the turn. Both can be charted while the text stays redacted.

Two more attributes place the span in context. `interaction.sequence` counts interactions starting from 1, and the count belongs to the Claude Code process rather than to the session, so it should not be read as a turn number within a session. `parent.source` records how the span got its trace parent. The value `env` means it parented under an inbound `TRACEPARENT`, the W3C trace context variable that Agent SDK and `claude -p` sessions read from their environment. The value `none` means the span began a trace of its own. Interactive sessions ignore an inbound `TRACEPARENT`.

Spans also anchor Claude Code's events, which are exported as log records. When tracing is on and a span is active, any event emitted at that moment receives the span's `trace_id` and `span_id`, which lets a backend place the event inside the trace.